Exhausted retries, a stall ceiling or an empty output in the transcript of a zero-scored eval case indicate that infrastructure broke, not that the model answered badly. Some harnesses record such a breakdown as a zero where others would report an error, which makes it resemble a real miss by the Claude-powered app. `/claude-api hillclimb` treats these as scored-in zeros, part of its harness/infra bucket, and requires deciding how to handle them before any scores are compared.